Sensitivity label rules in Claude Enterprise Inference hooks, part of the beta file checks, catch mistakes. They don't stop a member who sets out to get around them. The rule runs on the organization's AI security server and decides from the Microsoft Purview labels that Anthropic reads from an upload, but a label is only text in the file, and anyone able to edit the file can change or remove it. For that reason, never allow a file solely because no label was found.